**Absolute pixel coordinates in Claude API prompts**

Absolute pixel coordinates are the format to request when a prompt asks Claude where something is in an image. They give positions in actual pixels from the top-left origin of the processed image. Claude does poorly with normalized coordinates, which express positions on a fixed scale such as 0 to 1000. The guidance is the same for Claude 4.7 and later models and for other Claude models. An application that needs normalized values should ask for pixels and normalize them in its own code.